When a member of a Claude Console organization gives a thumbs up or a thumbs down, that feedback is submitted to Anthropic. This is the user feedback that the Admin-managed feedback setting in Claude Console controls. An Admin looking for the control over these ratings finds it as the feedback switch under Usage data and feedback, on the Data retention page.